An insurance firm's claims-triage agent runs on a Kubernetes cluster, installed months ago with two values files and a few command-line overrides. An engineer changes one setting and intends to pass Helm only the file she edited, since the rest hasn't changed.

That shortcut is risky for self-hosted Claude Managed Agents, because Helm can drop any values file or `--set` value that is left out. The server's settings live in the `server.config` value of the server Helm chart. To apply an edit, she goes to the top directory of the installed release's archive and runs:

```bash
helm upgrade cma-server kubernetes/server/chart --namespace cma-server --wait
```

To this command she adds every values file and every `--set` value that the servers use now, including the ones she didn't touch. A restart of the servers and a check of the rollout follow.